**Must fix, should fix, could fix**

Three priority levels sort the action items at the end of a sample code review command for Claude Code plugins. "Must fix" marks critical issues, "should fix" marks important improvements, and "could fix" marks nice-to-have enhancements. The prompt also requires that each item point to specific file locations and propose changes. This scheme forms the last phase, titled "Recommendations", of `complete-review.md`, the multi-component workflow example that the command-development skill of the plugin-dev plugin provides in anthropics/claude-plugins-official.